Priya's logistics team writes everything in Rust, and she wants a terminal chatbot that asks Claude questions using the team's shipment lookup tools. She is unsure where each request should go and how it proves who she is.

The Rust client in the Model Context Protocol (MCP) tutorial "Build an MCP client" handles this in a helper named `request_model`. On each call it reads `ANTHROPIC_API_KEY` from the environment, then POSTs the conversation history as JSON to `/v1/messages`, the endpoint of Anthropic's Messages API. Two headers travel with the request: `x-api-key` carries the key, and `anthropic-version` carries the client's `ANTHROPIC_VERSION` constant.

```rust
let api_key = std::env::var("ANTHROPIC_API_KEY").context("ANTHROPIC_API_KEY is not set")?;
```

If the variable is missing at that moment, the call returns the error `ANTHROPIC_API_KEY is not set`. Priya gets her key from the Claude Console and must keep it secure.